"Quick Probes," part 6 of the Video SDK Windows runbook in the partner-built Zoom plugin (anthropics/knowledge-work-plugins), lists three things to verify in a Zoom Video SDK integration:

- Token issuance and the join flow succeed once end-to-end.
- Audio/video publish-subscribe operations complete with the expected callbacks.
- Leave/rejoin works without leaked listener or stream state.

Like the rest of the runbook, the probes are intended for use before deep debugging.